With the mail settings and password saved, one step of email setup remains for self-hosted Claude Managed Agents, and its timing matters, because restarting the server fails a check in progress. On Docker Compose, open a terminal where no proxy, `SSL_CERT_`, `CMA_` or `ANTHROPIC_` variables are set, and reuse the `-f` options or `COMPOSE_FILE` value that brought the stack up. Then recreate the service:

```bash
docker compose up -d --force-recreate cma-server
```